**Running a skill in the Claude Small Business plugin**

Skills in Claude's Small Business plugin (Pro, Max, Ultra, Team and Enterprise plans) are task-specific instructions that can run without being named. The user describes the job in plain words in the chat bar, and Claude picks the skill that fits. If what comes back isn't the job that was meant, typing `/` brings up the list of skills so the user can choose one directly.